**Why installing an MCP tunnel does not verify it**

A successful install through Helm or Argo CD, or a run through Docker, says nothing about the signatures on a Claude Enterprise MCP tunnel release, since none of those tools looks at them. The signatures do exist, applied by Anthropic's release workflow to the `tunnel-client` image, the proxy image called `tunnel-gateway`, and the Helm chart. Checking them ahead of every install or upgrade is the engineer's job, and the tool for it is cosign, version 3 or newer.